**`batches.retrieve` and `batches.results` (Python)**

`client.messages.batches.retrieve(batch.id)` fetches a Batch API batch, whose `request_counts` shows how many requests ended each way. `client.messages.batches.results(batch.id)` then yields the individual results. The code below keeps Claude's message only when `result.result.type` is `"succeeded"`, and files it under `custom_id`, the unique label given to each request:

```python
batch = client.messages.batches.retrieve(batch.id)
print(batch.request_counts)

answers = {}
for result in client.messages.batches.results(batch.id):
    if result.result.type == "succeeded":
        answers[result.custom_id] = result.result.message
```